`on-work.sh`, the script that the poller runs for a work item in the openshell-policy quickstart (Anthropic's claude-quickstarts repository), takes a lock per Claude Managed Agents session and holds it for the worker's whole life. If a work item is delivered a second time for a session that is still live, that delivery blocks its poller for up to 300 seconds before giving up. The architecture document lists this wait among its open points.